`client.beta.organization.claude_tag.bundles.domains` handles the domains of a Claude Tag bundle and is a beta resource of the Anthropic Python SDK. Its methods are `create`, `retrieve`, `update`, `list` and `delete`. Calling `create(bundle_id, **params)` sends POST /v1/organizations/claude_tag/bundles/{bundle_id}/domains, and the object that comes back is a `BetaClaudeTagBundleDomain`. The example uses `client` for an SDK client, `bundle_id` for the bundle's ID and `params` for a dictionary of request parameters.

```python
domain = client.beta.organization.claude_tag.bundles.domains.create(
    bundle_id, **params
)
```